Suppose a teacher wants to lead an AI workshop for colleagues but has never worked through any of the related Claude Academy coursework. The right first step for that person is AI Fluency for pK-12 Educators, the main course, where personal fluency gets built. The order matters because the facilitation kit, AI Fluency for pK-12 Train the Trainer, takes it as given that the person running the session is already fluent.